**Before and After: Four Task Durations Compared**

Several examples in Anthropic's November 3, 2025 article "Building AI agents for startups" report how long a task took before and after automation. The table sets four of them side by side, with figures as the article gives them.

| Organization | Task | Before | After |
|---|---|---|---|
| ClassDojo | Teacher admin work per class roster | 20-30 minutes | Seconds |
| Inscribe | Fraud review cycle | 30 minutes | 90 seconds |
| eSentire | Security investigation analysis | 5 hours | 7 minutes |
| Biomni | Scientific research analysis | Three weeks | 35 minutes (800x faster) |

ClassDojo's result comes from Sidekick, a teaching assistant powered by Claude. The article put the platform's reach at 45 million users across 90% of US elementary schools.

Inscribe's Claude-powered AI Risk Agents automate document verification, fraud detection and risk analysis while maintaining strict data privacy standards. Review output for its financial institution customers rose 70x.

eSentire provides managed detection and response, protecting critical infrastructure in 80+ countries. It uses Claude to replicate the investigative processes of the elite analysts in its security operations center (SOC), with 95% accuracy and a 99.3% threat suppression rate reported alongside the time saving.

Biomni, developed at Stanford, automates literature reviews, bioinformatics analysis and experimental protocol design. The article said that it kept human-level performance on biomedical benchmarks and that its cloning experiments were validated as equivalent to 5+ year expert work.